**PayPal, Stripe, Square and Shopify compared for reporting**

The report-builder skill in Anthropic's small-business plugin assigns a different reporting role to each of three payment processors and to Shopify.

| System | What the skill says it is good for |
|---|---|
| PayPal | Settlements, fees, disputes, transaction detail |
| Stripe | Settlements, fees, refunds, subscription revenue |
| Square | In-person sales, per-location splits, tips |
| Shopify | Orders, SKU-level revenue, variant performance, fulfillment status, refunds |

PayPal and Stripe share settlements and fees, but disputes and transaction detail are listed under PayPal, while subscription revenue is listed under Stripe. Refunds appear for both Stripe and Shopify. Square is the one listed for in-person sales, tips and splits by location.

Shopify differs from the processors in what it describes. It holds order and product information, and the skill calls it the best choice for anything grouped by product. It has a gap on cost: cost of goods sold (COGS) usually is not in Shopify, so a margin metric needs QuickBooks or an uploaded cost file.

The overlap that carries a warning is between Shopify and Stripe. A Shopify order settled through Stripe appears in both systems, which creates a double-count risk. The skill tells Claude to handle it in three parts: pick one system as the revenue source for each report, state that choice in the report's summary, and use the other system only for fees and timing. In a report grouped by product, for example, Claude could take revenue from Shopify, say so in the summary, and consult Stripe only for fees and timing.